The finance lead at a small startup worries that an automated development pipeline will one day suggest an action that runs up a bill, and that nobody will have written a test for it. Twilio's Michael Carpenter described how his Feature Factory, a subagent pipeline built with Claude Code, handled this risk. He said every tool, operation and decision over the next 90 days of the project was filtered through his four-tier risk model, which runs from fully autonomous read-only queries to operations that are never autonomous. When chaos validation later tested whether the system would recommend operations that trigger billable API activity, the tier model caught it. Carpenter credited the architecture, which encoded the principle that operations with financial consequences require human approval, and he said nobody had needed to think of that specific test. His summary was: "Trust is architectural, not accidental."